To list published releases of the Claude API's Python SDK without using pip, an HTTP request does the job. Fetch the package's JSON from PyPI and look at the keys under `releases`, each of which is a version of `anthropic`. For an upgrade from 0.x, choose the newest 1.x among them. The request is made with curl:

```bash
curl -s https://pypi.org/pypi/anthropic/json
```